Changing a workspace or organization setting won't erase API requests and responses that were already copied. Such copies may exist in any workspace set to retain data, whether it uses your bucket or storage managed by Anthropic, once the organization gains access to the beta Enterprise Frontier Safeguards on Claude Models on Google Cloud (Anthropic managed). A copy is readable by your team only when Anthropic flags it for your review or you connect **Safety Case and Transcript storage**.